# Two credentials compared: your service account and the customer's token

Once a customer has linked their Claude organization through Linked billing (in beta on the Claude API), your back end holds two kinds of credential that are easy to confuse.

| | Operator service account | Customer's `access_token` |
| --- | --- | --- |
| Whose it is | Yours | The customer's own, separate from your service account's token |
| Which customer it concerns | The one whose user profile ID is in the `anthropic-user-profile-id` header | Only the customer who linked |
| Role | Sends every request for a customer in the standard flow | Needed to use a separate credential for each customer |

**The service account route.** The profile ID travels in a header that the SDK sets from its user profile parameter, which is `user_profile_id` in Python. That header attributes the request to the profile's usage no matter who pays. The payer, you or the customer, is chosen request by request. The exception is an organization that Anthropic has limited to billing customers, which must bill the customer. These requests need no OAuth tokens.

**The token route.** The code exchange, the call that trades the approval's authorization code for tokens, returns:

- `access_token`, which can bill that customer for up to 1 hour
- `refresh_token`, present if you asked for `offline_access`, which gets new access tokens
- `connection_id`, which belongs in the customer's record so that your back end can end the connection later

Both tokens are secrets. Save them even if you bill as the service account today, because the exchange returns them only once. Recovering a lost refresh token means unlinking the customer and having them link again.

The response does not name the organization that the customer linked.